**Does the Adaption plugin for Claude have separate tools for starting a training run and for checking on it afterward? I believe it does.**

It does. The Adaption plugin for Claude has five fine-tuning tools, and launching is separate from monitoring. `create_autoscientist_run` launches an AutoScientist run, which is the type of training run the plugin starts on Adaption. `get_autoscientist_run` retrieves a single run and `list_autoscientist_runs` lists the runs, so these two serve for following progress. The other two tools help before launch: `list_training_models` shows the available base models, and `recommend_autoscientist_hyperparameters` gives recommended hyperparameters (training settings) for a dataset.